**`$.tool.call` and `$.mcp.call` in Claude Code mods**

`$.tool.call` and `$.mcp.call` are a Claude Code mod's own tool calls. Claude Code 2.1.321 (November 9, 2026) changed them to raise no permission prompt. The change held even under the user's own ask rules, in `dontAsk` mode and in `-p` runs. Two controls remained in force for these calls: deny rules and organization policy.